An audit of an esports tournament bot on the Claude API lists every place where the code changes past turns, since such edits invalidate Claude's earlier `thinking` blocks. Two items involve server passwords: a one-time removal after an organizer pasted one, and a filter that masks passwords in turns already sent. The auditor proposes reverting both.

Removing a secret, personal data that must be deleted, or injected text is a deliberate change, not a finding to undo. Safety and privacy come before preserving thinking. The one-time removal stays, together with deleting every `thinking` and `redacted_thinking` block after the password's first appearance, or all of them if it was in `system` or `tools`.

The routine filter should be moved rather than dropped. A harness that regularly redacts sent turns should redact before the first send, so that the turn Claude first receives is already masked.